`model_usage` is the token breakdown inside the `span.model_request_end` event of Claude Managed Agents, meant for cost tracking and efficiency analysis. It holds four counts: input, output, cache creation and cache read tokens. The surrounding event adds `is_error` and `model_request_start_id`.

```json
{
  "type": "span.model_request_end",
  "id": "sevt_456",
  "is_error": false,
  "model_request_start_id": "sevt_123",
  "model_usage": {
    "cache_creation_input_tokens": 0,
    "cache_read_input_tokens": 6656,
    "input_tokens": 3571,
    "output_tokens": 727
  },
  "processed_at": "2026-04-07T04:11:32.189Z"
}
```